**Q: I keep searching the Zoom plugin's Windows Video SDK reference for a "streaming join context" struct and come up empty. What is it called? I can't locate the proxy or video preference structs either.**

All three have names that are easy to miss. In the Zoom plugin's Windows API reference in anthropics/knowledge-work-plugins, the streaming join context struct is spelled `ZoomVideoSDKSteamingJoinContext`, with "Steaming" and no "r". The other two begin with `tag` rather than `ZoomVideoSDK`: `tagVideoPreferenceSetting` is for video preference settings, and `tagProxySettings` is for proxy configuration.

```cpp
struct tagVideoPreferenceSetting {
    // Video preference settings
};

struct tagProxySettings {
    // Proxy configuration
};

struct ZoomVideoSDKSteamingJoinContext {
    // Streaming join context
};
```

The plugin's reference shows only a descriptive comment inside each of these structs and lists no fields for them.